Microsoft 365 is listed as "1 — supported" in the known-systems registry (`known-systems.md`) of the Claude for Manufacturing plugin, making it one of the plugin's four supported connectors. It is reached through an Anthropic connector that is read-only by default. Write access is available only when an administrator opts in, and the registry notes that there is no write path for Teams.